An analyst at a shipping firm stops a slow report, yet progress updates for it keep arriving in her assistant. Wen, who wrote the Model Context Protocol (MCP) server behind the report, needs to know what the server owes a client after a cancellation.

SEP-2575 ("Make MCP Stateless"), a Final proposal created 2025-06-18, sets two rules of different strength. The server SHOULD stop work on a cancelled request as soon as practical. It MUST NOT send any further messages for that request. If Wen's database query cannot be interrupted immediately, he should stop it when practical, but all messages for that request, including progress notifications and the final result, have to cease. Cancellation arrives as a closed SSE response stream on HTTP, or as `notifications/cancelled` referencing the request ID on STDIO.

SEP-2575 is a historical record; authoritative requirements are in the current MCP specification.